**`capp_` first or `apr_` first? Python SDK, Claude Tag domains `update` and `delete`.**

The `apr_` ID goes first. It identifies the domain entry and is passed positionally, while the `capp_` ID identifies the Bundle and goes in the `bundle_id` keyword. This differs from `create` and `list`, where the Bundle ID is the positional argument. For `update`, add a `match` object holding the fields that you want to change.

```python
client = anthropic.Anthropic()
domains = client.beta.organization.claude_tag.bundles.domains

domains.update(
    "apr_01Tk7mWb4XcQ9dF2yLs8Vn3e",
    bundle_id="capp_011CZkZjLP1cWxj5EtMmdgbq",
    match={"methods": ["GET", "HEAD", "OPTIONS", "POST"]},
)

domains.delete(
    "apr_01Tk7mWb4XcQ9dF2yLs8Vn3e",
    bundle_id="capp_011CZkZjLP1cWxj5EtMmdgbq",
)
```

Both calls belong to the beta Claude Tag API for Claude Enterprise organizations and need the `write:claude_tag` scope. A delete can widen Claude's network access.